**Upgrading the advisor while keeping the executor**

Some applications that use the advisor tool (beta) want a newer advising model without replacing the executor, the model that consults it. That is possible whichever executor is in place, because one advisor is accepted by all of them. Its advice arrives in encrypted form, a detail that affects code written to read the advice as text. The model in question is Claude Fable 5.2: set `model` in the advisor tool definition to `claude-fable-5-2`.